**An allowed host that still refuses a command**

Sofia maintains build tooling and asks Claude in her Slack channel to run a command that downloads a file. The request is refused. Her admin checks and confirms that the host is already allowed for the channel, which leaves both of them puzzled.

In Claude Tag, a blocked domain can refuse a request to a host that's otherwise allowed. This applies to commands Claude runs in the sandbox. The place to look is the bundles, or groupings of access, that apply to the channel:

1. Open the page of each bundle that applies to the channel.
2. Under **What's in it**, find the entry with the **Blocked** badge.
3. Select **Edit** or **Remove** from that entry's menu.

Sofia then starts a new thread and repeats her request. The download succeeding there confirms that the blocked domain was the cause.